The Claude Console includes cost and usage reporting, a feature meant to help manage API usage and the costs that come with it. The reporting lives on two pages. The Usage page, at platform.claude.com/usage, breaks API usage down across models and API keys. The Cost page, at platform.claude.com/cost, shows spending across models. Both are visible to users with the Developer, Billing, or Admin role.